**Q: We'd like our team to triage Claude Security findings across the whole workspace, old archived projects included. Which setting is that, and is a change to it logged?**

The setting is "Triage all projects", and it has two limits. It applies to members who have "View all projects", the setting that lets them open every project in their workspace. It also excludes archived projects: those members may triage findings in every project in their workspace except the archived ones, even though "View all projects" lets them open archived projects.

A change to it is logged by the Claude Compliance API. In the `GET /v1/compliance/activities` response, check the `updates` array of `ClaudeOrganizationSettingsUpdated` activities for type `claude_security_triage_all_projects_enabled`. Its `current_value` and `previous_value` fields are each an optional boolean or null.